After half an hour of adjusting sliders, Nadia, who is studying for a pilot's written test, finally understands why a wing stalls. She opens her notebook to record the insight and finds that she can't put it into words, and she suspects it will fade by the weekend.

The chat where she worked it out can supply a draft. After working through an inline visual, the interactive diagram or chart that Claude builds as part of its answer, a user can ask Claude to write up what clicked. Claude returns a paragraph to edit into notes.

Nadia can send: "Write up what clicked for me here so I can put it in my notes." She then revises the paragraph into her own words. To place the picture beside it, she can hover over the visual and choose Copy as image.